**Q: If I rotate the signing secret on our Claude organization webhook endpoint, the old secret keeps working for a while and I can look up the new one later, right?**

Neither is true. In the Claude API's beta organization Webhooks API, this call replaces an organization webhook endpoint's signing secret:

```
POST /v1/organizations/webhooks/{webhook_endpoint_id}/regenerate_signing_secret
```

The old secret stops working immediately, so there is no overlap period. The new secret is returned only in the response to this request, which means you can't fetch it afterward from another call. Capture the new secret from that response when it arrives, and be ready to switch over anything that still uses the old one.